**`running` under async tools**

`running` remains a thread's status while the agent responds, a script computes, or the server runs a call, and it holds even when another call waits on you. The session goes idle only when no thread is `running`. In Claude Managed Agents, async tools (beta) introduce no new status, stop reason or event type. What they change is the points at which a thread's status changes.